Two parts of an online auction platform need Claude. A back-office report can simply wait for each answer, while the live bidding service should not sit idle during a call. The Java lead asks whether this means two libraries, and how requests get assembled.

One library covers both, since the Anthropic Java SDK supports synchronous operations as well as asynchronous ones. Requests to the Claude API follow the builder pattern: call `builder()`, chain one method per setting, and finish with `build()` to get the request object.

```java
MessageCreateParams params = MessageCreateParams.builder()
    .model(Model.CLAUDE_OPUS_5_6)
    .maxTokens(1024L)
    .addUserMessage("Describe lot 14, a walnut writing desk")
    .build();
```

The back-office report hands `params` to `client.messages().create(params)`, where `client` is an `AnthropicClient`, and receives a `Message`. The bidding service uses the SDK's asynchronous operations instead of waiting.